**Q: We run Claude through Amazon Bedrock, and a sister team uses Google Vertex AI. Can either of us upload documents once and refer to them by ID?**

Not with the Claude Files API. That feature, which lets you upload a file and then reference it by `file_id` in Messages API content blocks, is unavailable on both Amazon Bedrock and Google Vertex AI.

The Files API is out of beta and needs no beta header when called as `client.files` in the Anthropic Python SDK 0.124.0 or later, but those two platforms still don't offer it. Neither of your teams should design around `client.files.upload` or `file_id` references for traffic that goes through Bedrock or Vertex AI.